A new type error after a minor upgrade of `@anthropic-ai/sdk` can be consistent with the release policy of the Anthropic TypeScript SDK. Minor versions may carry incompatible changes that touch only static types and break nothing at runtime. They may also alter internals that code can technically reach but that were never meant or documented for external use, and they may include changes unlikely to matter in practice to the vast majority of users. These three categories are the stated exceptions to the SemVer (semantic versioning) conventions that the package generally observes.